Nearly half of all new committed code comes from AI in companies that install a particular coding platform, by the account of one of that platform's own people. The speaker was Jeff Wang and the platform is Windsurf, whose IDE and Cascade agent are powered by Claude. Anthropic's customer case study on Windsurf carries his statement and uses the "nearly half" figure as one of its headline numbers.